The MCP tunnel proxy decides where each request goes once it is inside your network. In MCP tunnels on Claude Platform (research preview), this Anthropic component reads the request's hostname and uses it to select an upstream MCP server, meaning an MCP server running in your private network. Every upstream is exposed as one subdomain under your tunnel domain. The proxy also validates that upstream IPs fall within an allowed range.